**Glossary of names on the Claude Startups page**

Several similar names appear in Anthropic's presentation of its startup program. The entries below separate the program, the products, and one event.

**Claude Startups.** This is Anthropic's program for early-stage founders building on Claude. Members get offers, tools, and events to help run their business using Claude, including access to discounts and credits worth up to $45,000 from companies building with Claude.

**Claude API.** One of three Claude products presented for startups, the Claude API lets a company add Claude models with a single integration.

**Claude Code.** The second product is a tool for shipping software. A developer describes what is needed, and Claude Code works across the code to build it, debug it, and ship it.

**Claude Managed Agents.** With the third product, startups create production agents of their own that have MCP, code execution, and tool use. By Anthropic's account, the path from prototype to deployed agents takes days.

**Claude Founder House San Francisco.** Anthropic listed this event for October 6–8, 2026, during SF Tech Week, and described it as built for the next generation of great AI companies. The invitation was to cowork with the Anthropic team and join talks and workshops.

**Founder Salon.** This was the announced closing event of Claude Founder House San Francisco.